**What Disconnect deletes in Claude Tag**

**Disconnect** on a Slack workspace makes Anthropic delete that workspace's Claude data:

- sessions and transcripts, including members' direct-message conversations with Claude there
- channel, workspace and direct-message memory
- routines set up in its channels, and artifacts published from them
- its scopes, with their instructions and bundle bindings
- links between members' Slack and Claude accounts

Deletion starts as soon as the admin confirms, runs to completion in the background, and can't be undone.